**Adding and editing Zoom users over GraphQL**

Editing an existing Zoom user takes the user's ID and an input typed `UserUpdateInput!`:

```graphql
mutation UpdateUser($userId: ID!, $input: UserUpdateInput!) {
  updateUser(id: $userId, input: $input) {
    id
    firstName
    lastName
    department
  }
}
```

Adding a new user takes a `UserCreateInput!` passed to `createUser(input: $input)`. In the sample, that input has `action` equal to `"CUST_CREATE"` and a `userInfo` object holding `email`, `firstName`, `lastName` and a `type` of `"BASIC"`. Both mutations belong to the beta Zoom GraphQL API as illustrated by the partner-built Zoom plugin in Anthropic's knowledge-work-plugins repository.